`BetaRefusalFallbackInterceptor`, part of the Claude Java SDK, handles refusal fallbacks in the client instead of on the server. Refusal fallbacks are the opt-in mechanism without which a refused request simply stops. The server-side form is the beta `fallbacks` parameter with the header `server-side-fallback-2026-07-01`, and the interceptor covers providers that have no such server-side support. The Java SDK repository includes an example class for it, `FallbacksExample`.